Finding out which roles a group has been assigned takes one request to the Claude API: Get Compliance Group, at `GET /v1/compliance/groups/{group_id}`. The answer comes as role IDs, for example `rbac_role_01SGBg3kEnZrdsVR2QmyJbvD`, collected in an array of strings. That value may also be null instead of an array, and a client has to handle both cases. The field holding it is named `roles`.